**Q: How do you price a step up in effort level, or a larger Claude model, before testing it in a measured latency search?**

You can't, and the search accounts for that. Both moves count as paid levers, meaning changes that have to be weighed against the cost limit per task. Their cost per task, though, is known only once they have run. So they aren't simply priced and set aside as "not tried", which is what can happen to other paid levers when no limit was named. In the sweep of model x effort x thinking, the larger model or higher effort level is given the quick first pass, a run on a subset of the eval's tasks. It is then judged on the cost per task measured in that pass.